**Cache diagnostics: opting in**

Cache diagnostics makes the Claude API compare each request with its predecessor on the server, replacing payload logging and manual diffs. It exists only on platforms that offer it, and it is off until requested. To opt in, send a `diagnostics` object on every request. The first request uses:

```json
"diagnostics": {"previous_message_id": null}
```

Each later request sets `previous_message_id` to the `id` of the previous response:

```json
"diagnostics": {"previous_message_id": "<id of the previous response>"}
```